**existing_rules.txt in tres-erp-rule-suggestions**

`existing_rules.txt` captures an organization's current ERP rules for the `tres-erp-rule-suggestions` skill, part of the TRES Finance plugin for Claude Code. Claude is told to fill it from this query:

```graphql
query {
  erp(limit: 1) {
    results { id customRules defaultRule }
  }
}
```

The `customRules` field returns full structured rule objects. For every rule, the file gives its name, a summary of its conditions, and its account assignments.